**Pull request: surface Claude's reports and stop needless waits in the backup agent**

*Scope.* The agent calls the Claude API and runs backups as async tool calls: each call is first answered as running, and Claude can call `wait` until more results arrive.

*Change 1: a send-to-user tool.* Users need to see Claude's report on one backup while another is still running. The new tool sends the user a message and is declared in `tools` on the first request, alongside the wait tool. The system prompt now instructs Claude to use it for those reports and to reply in ordinary text when no call is running. We adapted the sample send-to-user tool from the Prompting Claude Fable 5 guide, which isn't specific to that model.

*Change 2: update wording.* Running results sent during a backup used to repeat the whole log. Their `content` now has the job ID, a statement that the work is still running, and only output that hasn't been sent.

*Change 3: final results always have text.* When a running result had already carried the last log lines, we closed the call with a `completed` result and no `content`. The API accepts that, but Claude might call `wait` expecting more output. The final result now has a short line in the style of `Job 12 has finished.`

*Known limitation for reviewers.* Change 1 is not a delivery guarantee. The send-to-user tool and the recommended text for answering a wait call only raise the likelihood that we get Claude's reply or report, since Claude can still write text and then call `wait`. The recommended text helps less on Claude Fable 5 than on the other models, so the UI must not assume that a report always appears.